**Q: If I had to boil plugin-dev's advice on agent system prompts down to a short list, what would be on it? And am I supposed to copy its patterns word for word?**

The conclusion of plugin-dev's system prompt design guide (`system-prompt-design.md`) lists five qualities of effective system prompts. They are specific (clear about what and how), structured (organized with clear sections), complete (covering normal and edge cases), actionable (providing concrete steps) and testable (defining measurable standards).

On the second question, the guide's patterns for analysis, generation, validation and orchestration agents are meant as templates. It says to customize them for your domain and to iterate based on agent performance.